Two AWS accounts serve a bird-identification app: one holds the bucket for Claude data, the other runs analytics. A developer creates a role in the analytics account called `anthropic-efs-viewer`, and every request that it makes to the bucket is refused.

The name is enough to cause that. The bucket policy in the Enterprise Frontier Safeguards (EFS) CloudFormation template refuses every IAM role whose name starts with `anthropic-efs-`. The only exception is a role that meets three conditions together: it is in the bucket's own AWS account, it has no path, and its name starts with `anthropic-efs-<RoleDigest value>-`. `RoleDigest` is the 20-character value that makes the stack's role names its own.

A customer's role that needs the bucket, including the role that deploys the template, keeps `anthropic-efs-` out of both its name and its path. A name like `birdapp-transcript-viewer` avoids the rule.